Something puzzles Lena, who runs a genomics core. After a plugin updated, one lookup fails when code runs in the cloud, yet the same lookup succeeds from the lab's connected cluster.

This matches how Claude Science handles new sites. When a plugin update adds a site, the plugin updates, but the new site waits until it is allowed. Until then, anything that uses that site may not work.

The wait applies to code that runs in the cloud. Code on a server, lab machine, or cluster that you connect may reach the new site before it is allowed, for example over SSH or with the sandbox off. Cloud code may also reach it early if your network settings already name that site. Lena's fix for the cloud failure is to have the new site allowed.